# Troubleshooting: the Plugins API returns 429 Too Many Requests

**Applies to:** the Plugins API for Claude Enterprise organizations, which manages plugins, their versions, and plugin marketplaces.

**Symptom:** A request returns `429` with a `retry-after` header, which gives the number of seconds to wait.

**Cause 1: the organization went over a rate limit.**

| Requests | Limit per organization |
| --- | --- |
| Reads: every `GET` endpoint, plus marketplace validation | 300 per minute |
| Writes: creating a plugin or version, changing the served version, deleting, setting or removing an installation setting, updating a marketplace | 60 per minute |
| Marketplace validation, across both validation endpoints | 10 per minute, in addition to the read limit |

Marketplace validation checks marketplace content before you connect it. Both of its limits are checked before the request body is read.

Read the `anthropic-ratelimit-requests-*` headers to see which limit is involved. On a `429`, they describe whichever limit refused the request. On other validation responses, they describe the 10-per-minute limit.

A job that sends few requests can still be refused, because the limits are counted across all of the organization's keys. Other Admin API traffic is not the cause, since these limits are separate from the organization's other Admin API limits. For a read that passes `organization_id`, look at the organization where the key was created, or at the parent organization if the key has none of its own. The read counts there.

**Cause 2: the service briefly has no capacity.** An upload, a change to the served version (the version members get), or a validation can return `429` with `retry-after` for this reason.

**Cause 3: too many content scans.** An upload returns `429` when the organization has exceeded its content-scan rate.

**Fix:** All three causes have the same remedy. Wait for `retry-after`, then retry the request.